**An out-of-memory restart in the middle of a token change**

Picture a tunnel pod that is OOM-killed moments after an operator rotated the token by hand. It restarts with the previous token and fails to reconnect; an eviction or node drain would end the same way. On a Helm-deployed Claude Platform MCP tunnel (research preview), this exposure lasts until the `mcp-tunnel-token` Secret has the new value and the rollout has finished, so update it without delay. Programmatic access, based on Workload Identity Federation, suits stricter availability needs because the chart handles rotation atomically. The cause is the Console's **Rotate token** button, which invalidates the current token on click.